Administering a Greenhouse workspace means handling users, job permissions, departments, offices and custom fields, and Claude can manage all five. For reference data, Claude can look up roles, sources, referrers, email templates, pay inputs, and close and rejection reasons. The Claude marketplace describes this work under "Organization setup" in its listing for the official Greenhouse MCP server, the connector that gives Claude access to Greenhouse.